Going from `1.0.0.9` to `1.0.0.10` is the example that the claude-for-msft-365-install plugin uses for fixing a stale deployment of the Claude Office add-in. The symptom is a manifest re-upload that gets accepted while nothing actually changes, which happens because Microsoft 365 caches by ID plus version. A higher fourth segment gets past the cache. The admin makes that change in the `<Version>` element of `manifest.xml` and afterwards re-validates the file with `npx --yes office-addin-manifest validate manifest.xml`.